The front desk at a veterinary clinic uses an agent to rearrange next week's appointments. A receptionist sends three requests, realizes the wrong week is selected, and types "stop." That word goes out as an ordinary message and waits its turn behind the others.

Claude Managed Agents (beta) has a dedicated event for this: `user.interrupt`. It jumps ahead of any pending user messages and forces the session into `idle`, which makes it the right mapping for "stop," "nevermind" or "cancel." In TypeScript:

```ts
await client.beta.sessions.events.send(sessionId, {
  events: [{ type: 'user.interrupt' }],
});
```

One state behaves differently. A session created with a budget pauses at its spending cap with `stop_reason: budget_reached`. While it is paused there, the interrupt is accepted but ignored: it is never persisted and changes nothing.